`DiscoverResult` is the reply that identifies a modern server when a Model Context Protocol (MCP) client sends the `server/discover` probe over the stdio transport (specification 2026-07-28). Modern means that the server uses per-request metadata instead of the legacy `initialize` handshake. On receiving a `DiscoverResult`, the client reads `supportedVersions`, selects a protocol version that both sides support, and continues.